**Timeline: a Claude Enterprise member loses a phone**

**09:10.** Jane Smith reports that her phone is missing. She remains an employee, so the administrator picks the Admin API's sign-out endpoint, `POST /v1/organizations/users/{user_id}/sign_out`, which is in beta for Claude Enterprise organizations. It suits lost or stolen devices, security incidents and accounts under investigation, because it signs the person out on every browser and device while membership, seat and role stay in place.

**09:12.** The endpoint takes a member ID, and the administrator has only an address typed as `Jane@Example.com`. The member list's `email` filter is case-insensitive and also tolerates variants such as `jane+hiring@example.com` for `jane@example.com`, so the lookup works. With a key holding `read:members` and `write:members`, the administrator runs this Python SDK script:

```python
import anthropic

client = anthropic.Anthropic()

for user in client.organization.users.list(email="Jane@Example.com"):
    print(f"{user.id}: {user.email} ({user.role})")

user = client.beta.organization.users.sign_out("user_01AbCdEfGhIjKlMnOpQrSt")
print(f"id: {user.id}")
```

The ID in the `sign_out` call is the one that the list returns for Jane.

**09:13.** The request returns 200 with Jane's member object. Her `role` still reads `user`, and the other fields match what they were before.

**09:20.** Jane asks why her individual plan on her home laptop also signed her out. The sign-out applies to her entire Claude account, which includes sessions on an individual plan and in any other organization she belongs to.

**09:22.** She signs in again on her work laptop. The endpoint allows that immediately, since it isn't a way to keep a person out.